**Is typing "make me a deck" in chat the only way to start one in Claude?**

There is a second entry point for Claude Slides. Open Artifacts in the sidebar, look under Make something new, and start a deck from there. A conversation opens, and you describe the presentation you want in it, just as you would in any other chat. Either route ends in the same place: a deck beside a conversation with Claude. Asking inside an existing conversation still works too, so pick whichever is closer to hand when you decide you need slides.